**Conflicting `isolatePeerMachines` values in Claude Code**

*One settings file has `isolatePeerMachines` true, another has false. Which applies?*

It depends on where the `true` sits. This Claude Code key, which requires your approval before Claude's `SendMessage` reaches one of your sessions on another machine, is allowed in user, project, local, and managed files.

A `true` from managed settings, `--settings`, `.claude/settings.local.json`, or user settings beats every `false`.

A `true` in the shared `.claude/settings.json` is weaker. It holds unless `false` comes from the `--settings` flag, from a `.claude/settings.local.json` that git doesn't track, or from managed settings other than the user-writable Windows HKCU registry. Those exceptions apply from v2.1.361; in earlier versions the shared file's `true` won against any `false`.